**Five minutes, one hour, and one slot out of four**

Three numbers describe the breakpoint that the Claude API places on a developer's behalf. Left unconfigured, its cache entry has a time to live of 5 minutes. It can last 1 hour if the request says so. It also counts against the limit of 4 breakpoints per request, leaving 3 for markers written on individual blocks. The breakpoint in question belongs to automatic caching, and the longer lifetime is chosen by adding `ttl: "1h"` to the top-level `cache_control` field.

```json
{
  "cache_control": {"type": "ephemeral", "ttl": "1h"},
  "messages": [
    {"role": "user", "content": [{"type": "text", "text": "Review my draft."}]}
  ]
}
```